`PerfField` has three string properties in the hillclimb/v2 schema for `state.json`, the file passed from adapter to renderer. `id` identifies a runtime field to surface in the eval report, and `label` and `unit` may each be left out.

```ts
{ id: string, label?: string, unit?: string }
```

These objects make up the optional top-level `perf_fields` array. They cover runtime data, whereas the graded criteria are described separately by `Metric` objects in `metrics`.